**Five mistaken beliefs about async tool results on message threads**

Message threads are a Messages API beta (header `message-threads-2026-08-12`) that store a conversation briefly so that continue requests send only new messages. A late result is the outcome of an async tool call, sent on a later request. A replay is a new create request that carries the full conversation from your own copy.

*"A thread I used seconds ago will take the result."* It might not. Handle a 404 with code `thread_not_found` on every continue request that sends a late result, however fresh the thread is.

*"I can find out beforehand whether a thread accepts late results."* Some threads refuse them entirely, and the 404 on the continue request is your only notice.

*"One replay fixes the conversation for good."* The replay delivers the result it includes. The new thread can still expire, and on some threads every request with a later result produces the 404 again.

*"Threads help every long agent loop."* A thread expires 5 minutes after its last request, so a call that runs for minutes can outlive it. Each such result costs a 404 and a replay. When that describes most of your late results, omit `thread` and send the conversation normally.

*"The SDK's thread helper holds on to whatever I give it."* Its replay does resend late results and running results (those sent for a call still in progress) as you sent them. A helper call can also fail before a response starts, and an API error is one such failure. The helper then discards the messages passed to that call, and your code must pass them again.